Two years of working with AI coding tools came first for the engineers at Optiver, a global trading firm, and then late 2025 brought a step change. Head of Platform Engineering Pat Cooney called it "an adoption moment that we hadn't seen before, even with the existing coding agents that we had." The product he was talking about was Claude Code.